**Was there a Code w/ Claude 2026 talk on actually shipping agents to production? What did it cover?**

There was one called "How to get to production faster with Claude Managed Agents." Its subject was how to build and deploy a production-grade agent at scale, using Managed Agents on the Claude Platform. Anthropic's session description frames Managed Agents as handling the layer that developers previously spent development cycles on, namely secure infrastructure, state management, permissioning, and the rework of agent loops for every model upgrade. The session's page on claude.com offers a recording to watch.